**Q: Claude Code says "Can't read the current directory (EACCES)". Does that mean my folder got deleted?**

No. A deleted or moved working directory produces different wording, such as `The current directory no longer exists (it was deleted or moved).` When Claude Code can't read the working directory for some other reason, such as a permissions change, it names the error code in the message instead:

```text
Can't read the current directory (EACCES). Start Claude Code from a different directory.
```

The code in parentheses, `EACCES` here, tells you which error Claude Code hit. As the message says, start `claude` from a different directory. On macOS, an `EPERM` code in `~/Desktop`, `~/Documents`, `~/Downloads` or iCloud Drive usually means macOS is blocking your terminal app from that folder.